A mobile team's release checker runs eight Claude workers in parallel. One raises an exception, the program exits, and no release report is produced even though seven workers were fine.

Failure isolation in Claude's Python orchestration-mode example addresses this. Its fan-out function, `run_workflow`, sends each subtask to a subagent, which is a small nested agent loop. Each dispatch goes through an inner `run_one(prompt)` function that wraps this call in a `try` block:

```python
return journaled(prompt, lambda: run_subagent(model, prompt))
```

`run_subagent` runs the loop, and `journaled` returns a saved result for the prompt or computes and stores one. An `except Exception as error` clause returns an error string when something breaks. One broken subagent thus degrades to a line of text, and the run carries on. For the release checker, the same wrapper yields seven reports and one error message.